A website-testing agent sends Claude screenshots and long page dumps. To keep requests small, its code goes back every few turns, shrinking old screenshots and cutting old dumps down to their first lines. On Claude Opus 5.6, later requests begin returning 400 errors.

Claude Opus 5.6 is one of the models with preserved thinking, where reasoning is tied to the conversation content that preceded it. If client code clears, shortens or re-encodes something it already sent to the Claude API, the thinking after that item becomes invalid, and the request can get a 400 error.

Do the size reduction up front. Shorten each tool result and downscale each image before sending it the first time, then resend exactly that version. To clear old tool results later, use context editing, a beta feature enabled by the header `context-management-2025-06-27`.